A backend developer inherits a large server and wants a shortlist of code that could be closed off safely. She does not know how to get from a huge repository to such a list.

The Default Attack Surface Reduction stage of the Claude Security plugin has Claude build two inventories. The first covers the entry points: network listeners and their pre-auth message handlers (those that run before login), entry files, exposed endpoints, and any bundled tools. The second covers what a default install actually uses, and Claude establishes it by reading.

The shortlist comes from comparing the two. The gap between "reachable by default" and "used by default" is the candidate set. On her server, an endpoint that is exposed under the shipped configuration but that no default functionality uses would be a candidate.